**`createMemoryState()` and message deduplication**

`createMemoryState()`, called in `src/bot.ts` of the Chat SDK × Managed Agents quickstart, is where Vercel's Chat SDK keeps its message deduplication, and that state is per-instance. Duplicate deliveries of the same message ID could therefore each start a research turn. As shipped, `useChat` sends each message once, so the issue matters when retries or a second chat surface are added. The fix is `createRedisState()`.